**How big is the archive behind the CNA TAIWAN NEWS connector?**

According to its Claude marketplace listing, the 中央社新聞 CNA TAIWAN NEWS connector draws on three large collections: more than four million news releases, over forty thousand world yearbook entries, and more than three million news photos. These figures are the listing's own claims about the data that Claude can reach through the connector, which queries the proprietary database of Taiwan's CNA (中央社). Access to any of it depends on having an active account with a registered subscription plan.